A CTO's runtime loses support in a few months, while a peer at another firm has no deadline for a similar upgrade. He asks whether both should review agent-written changes equally deeply.

Anthropic's guide "How to prepare for AI-driven code modernization projects" says the promotion policy, the tiered path that sets the depth of human review, should reflect where a project sits between speed and review depth. A modernization racing to a hard deadline, such as a runtime losing support, needs a faster policy with lighter human review and an explicit agreement to accept more risk per change. One on a longer timeline can afford deeper human review and a slower cutover.

Stakeholders will land at different points depending on their risk appetite and constraints, so the guide says it is worth locking in the position before the work starts.